**I assume the authentication skill in Automations.app's API Connections plugin needs my real API keys and only handles OAuth. Is that so?**

Both assumptions are mistaken. The skill is `api-auth-method-mapping`, in the API Connections - Automations.app plugin on the Claude marketplace. Its listing states that it designs authentication for an API connector without sharing real secrets, so your actual keys are not part of the design work. OAuth is only one of the methods it covers: the listing also names API keys, bearer tokens and vendor-specific methods. The design is least-privilege, meaning the connector gets only the access it needs.